**So when the refresh date arrives, I still have to review things before a reaffirmation goes to custodians?**

That's right. The `legal-hold` skill in the litigation-legal plugin of Anthropic's claude-for-legal repository does not auto-refresh a hold without review. A refresh is the periodic reaffirmation of an existing legal hold, scheduled by the `next_refresh` field in the matter log, `_log.yaml`. The default cadence is 6 months, adjustable per matter.

Even when `next_refresh` comes up, the user reviews scope changes before the refresh notice goes out. Those changes can include new topics surfaced in discovery, new custodians or new systems. The skill drafts the refresh notice when the date has passed or when you invoke it manually, but the date alone never sends anything.